Counting tool calls will never tell you how often an agent asked for guidance, since a consultation with the advisor model in Claude Managed Agents (beta; unavailable on Amazon Bedrock) produces no `agent.tool_use` event. Filter by name instead. On thread lifecycle events, compare `agent_name`; on the `agent.thread_message_received` event carrying the advice, compare `from_agent_name`. Java and PHP spell these `agentName` and `fromAgentName`, while C# and Go use `AgentName` and `FromAgentName`. The value to match in both places is `anthropic.advisor`.